**With default settings, how many times can one Ruby call hit the Claude API, and which failures trigger another try?**

Three attempts at most: the original plus up to two retries. The Anthropic Ruby SDK does this by default, for these errors:

- connection errors
- timeouts
- 408 Request Timeout
- 409 Conflict
- 429 Too Many Requests
- 5xx server errors

Only three 4xx codes appear on that list, while the whole 5xx range does. One exception applies: when a response carries an `x-should-retry` header set to `true` or `false`, the SDK obeys the header in place of the status. The `max_retries` option changes the retry count or disables retries.